**Who must sign in after gateway login keys are deployed**

A developer who picks a cloud provider with an environment variable, for example `CLAUDE_CODE_USE_BEDROCK`, can use Claude Code without signing in to the Claude apps gateway, Anthropic's self-hosted SSO gateway. Other developers are expected to finish the gateway sign-in after an administrator puts the managed settings file containing `forceLoginMethod` and `forceLoginGatewayUrl` on their machine. Until they do, Claude Code shows them a message saying that administrator policy requires a Cloud gateway sign-in.